Nothing official exists on the question Priya is handling for a logistics app. All she has is a teammate's chat message, a forum thread, and a hunch based on how a comparable account was handled.

The `/customer-research` skill in Anthropic's customer-support plugin rates each of these differently in its five-tier ranking of sources. Tier 3 covers chat, email and calendar notes and is rated Medium, because these are informal and may be out of context or speculative. Tier 4 covers the web, forums and third-party docs and is rated Low-Medium, since they may not reflect the specific situation. Tier 5 covers inference, analogies and best practices and is rated Low.

So the chat message is Priya's strongest evidence, the forum thread comes next, and the comparison with another account ranks last. The skill says Tier 5 material must be clearly flagged as inference, not fact.